A real-estate startup runs a long agent session that compiles neighborhood reports. Halfway through, the developer notices costs climbing and looks for a way to attach a spending limit to the work already under way.

Claude Managed Agents (beta) does not allow that. A session budget, which caps spend at public list prices, belongs at session creation, and a session created without a budget cannot receive one afterward. To halt this session she can send a `user.interrupt` event, which stops the model response immediately. From now on her code should set a budget on every session it creates, with `max_list_cost.amount` given as US cents in a string: `"500"` is $5.

A second rule matters when a capped session pauses at its limit. The cap can be changed or removed, but removal is one-way: once a session's cap is removed, no new cap can be set on that session.